Every time new employment records arrive, a data operations manager watches her team spend weeks sorting job names into standard categories. She is looking for evidence that another company has shortened this kind of work.

Aura Intelligence, a workforce analytics company, faced a similar delay. Title classification, the sorting of job titles into roles, used to take Aura 2-3 months. According to Anthropic's case study, Aura reduced it to a 30-minute automated process by using Claude in Amazon Bedrock. The earlier approach relied on basic manual lookups and fuzzy matching, applied to 200 million titles and industry pairings in multiple languages. The reduction is Aura's own result on its own data, as Anthropic's case study reports it.